Work that once required a team of engineers can now be shipped by a founder personally, thanks to agentic coding (programming carried out by an AI agent). That compression is the reason a good idea carries a founder further in 2026 than it ever did before, according to "The Founder's Playbook: Building an AI-Native Startup," a guide that Anthropic published on claude.com.